**I'm new to this area and curious: how did a regulated firm like Man Group get Claude Code to do quant research the way its own people do? What was the secret?**

Tushara Fernando addressed this in the Code with Claude London session "Building signals that trade themselves." The session description names two components: a governed skills framework and a core data layer. Together they taught Claude Code how Man Group's quants have worked for decades. The description presents these two pieces as what made it possible, inside a regulated investment firm, for trading signals researched, backtested and proposed by AI to reach production and run real capital.